**Worked example: reading a plugin marketplace validation report**

An administrator in a Claude Enterprise organization calls the Plugins API's Validate Plugin Marketplace Repository endpoint on a public GitHub marketplace. (Claude Platform organizations and those with HIPAA readiness enabled cannot use the API.) A 200 response has this shape, shown with placeholder text:

```json
{
  "commit_sha": "9fceb02d0ae598e95dc970b74767f19372d61af8",
  "manifest_error": "manifest_error",
  "manifest_error_code": "marketplace_sync_manifest_not_found",
  "plugin_errors": [
    {
      "error": "error",
      "error_code": "marketplace_sync_plugin_missing_manifest",
      "name": "name"
    }
  ],
  "plugin_warnings": [
    {
      "name": "name",
      "warnings": [
        {
          "error_code": "marketplace_sync_zipball_symlink_dangling",
          "message": "message"
        }
      ]
    }
  ],
  "ref": "main",
  "total_plugin_count": 0,
  "type": "plugin_marketplace_validation_report",
  "valid": false
}
```

The object is a `BetaPluginMarketplaceValidationReport`. It covers whether `marketplace.json` is well-formed, which plugins a synchronization into claude.ai would skip and why, and which plugins have warnings.

Reading starts with `valid`, `ref` and `commit_sha`, then moves to `manifest_error` and `manifest_error_code`; `marketplace_sync_manifest_not_found` is one such code. Each item in `plugin_errors` holds `name`, `error` and `error_code`. Items in `plugin_warnings` nest one level deeper: a `name`, then a `warnings` list whose members have `error_code` and `message`.

Plugins whose source lies outside the marketplace need careful reading. Those on GitHub are fetched anonymously, so a private one shows up as not found or as needing a GitHub sign-in. Those on any other host are not fetched at all, and the report notes that they will be checked when the marketplace actually synchronizes.

The administrator saves the JSON at once, because the report is not a stored object and cannot be retrieved afterwards.